Membership in a project decides whether a Claude Code cloud session or a Claude Code cloud scheduled task shows up in the Compliance API. If it belongs to a project in the new projects experience, it is returned; otherwise it is not, even though it ran in the cloud. Apart from the new projects experience, only Claude Duet, Claude Tag and Cowork feed the family in question, the remote session endpoints that Claude Enterprise organizations can call.